Months before a publishing house adopted infrastructure as code, its editors were already members of an access group. Aisha, the new platform engineer, wants Terraform to take over those existing memberships.

The Anthropic Terraform provider (public beta) supports importing them into `anthropic_rbac_group_member`, the resource for a User's membership in an RBAC Group. She uses the `terraform import` command with a composite ID made of the group's ID and the user's ID, in that order, separated by a slash:

```shell
terraform import anthropic_rbac_group_member.example_rbac_group_member '<rbac_group_id>/<user_id>'
```

The first argument is the resource address in her configuration. In the second, she replaces `<rbac_group_id>` with the ID of the RBAC Group and `<user_id>` with the ID of the User. The two parts match the resource's required arguments, `rbac_group_id` and `user_id`.